**What does the Wealthbox plugin for Claude actually do?**

The Wealthbox plugin, listed in the Claude marketplace on claude.com, provides advisor workflows for Wealthbox CRM. Its listing names five areas of work: onboarding data orchestration, client service request tracking, recommendation and suitability records, client meeting preparation, and identifying clients affected by external changes. In practice, an advisor can use it to assemble onboarding data, turn a client's request into a tracked process, document a recommendation with its rationale, get a briefing before a meeting, or find out which clients and prospects an outside change is likely to touch.